**Deciding where a Claude Code style file belongs**

The level at which a style is defined determines the folder for its Markdown file. A style kept at the user level goes under the home directory, in `~/.claude/output-styles`. One defined for a project belongs in that project's `.claude/output-styles`. For managed policy, the file sits in `.claude/output-styles` within the managed settings directory. A plugin author can bundle styles as well by including an `output-styles/` directory in the plugin. These are the places where Claude Code's custom output styles live.